Zoom OAuth token lifetimes, as given in the authentication-flows guide of the partner-built Zoom plugin, are the same for access tokens across all four supported flows: 1 hour. Three of the flows, namely Authorization Code, Authorization Code + PKCE and Device Code, also carry a refresh lifetime of 15 years in the guide's table. For Server-to-Server OAuth the guide shows only the 1 hour figure and lists no refresh lifetime.